**What happened to the old Workbench, and do my saved prompts carry over?**

*I kept a lot of prompts and evals in the Claude Console Workbench and assumed they'd show up in the new version automatically.*

They don't carry over. On July 17, 2026, Anthropic announced the sunset of the legacy Workbench at platform.claude.com/workbench, with access ending on August 17, 2026. The updated tool in the Claude Console lives at platform.claude.com/playground, and it does not support the legacy saved prompts, variables, or evals. For data worth keeping, the announcement pointed to two export locations: the banner, and **Organizational Settings**.